**Q: I'm new to Claude's beta Messages API and came across a type for describing JSON output. What goes in it?**

That type is `BetaJSONOutputFormat`, and it is a small object with two fields. The `type` field is the literal string `"json_schema"`. The `schema` field holds the JSON schema of the format, and the API reference types it as `map[unknown]`, meaning a map whose values have no fixed type. Neither field is marked optional. An instance with a simple schema looks like this:

```json
{
  "type": "json_schema",
  "schema": {
    "type": "object",
    "properties": { "city": { "type": "string" } }
  }
}
```

The outer `type` identifies the format object, while everything under `schema` is the JSON schema that you write.